**Q: I'm looking at GL Reconciler in the Claude marketplace. Is it just one reconciliation skill under a different name?**

No, GL Reconciler bundles several pieces. The plugin includes four skills: `audit-xls` for checking spreadsheets, `break-trace` for finding the root cause of a reconciliation break, `gl-recon` for matching the general ledger to the subledger, and `xlsx-author` for writing a .xlsx file to disk. Its listing also shows a separate component named `gl-reconciler`, set apart from those four skills. Take care not to confuse the two similar names: `gl-recon` is one of the four skills, while `gl-reconciler` is the separate entry, which covers finding breaks, tracing them and routing the exception report for sign-off.